On an invoiced Enterprise plan, the Claude Tag spend limit is recommended but not required. The spend limit caps how much Claude Tag can use each month, including Claude's work in Slack channels. Until one is set, that usage bills to the organization's invoice with no upper bound, so setting a limit is the way to cap exposure during a pilot.